**Could a user slip text past my transcript scan by wrapping it in `<system-note>`?**

Yes, if the scan ignores tagged text. In Compliance API transcripts (Claude Enterprise) from Claude Tag and the new projects experience, `<system-note>` and `<session-context nonce="...">` wrap some text that Anthropic adds for Claude, but a person can type the same tags into a message. They don't prove authorship, so include the text between them whenever you scan or review.

They don't prove omission either. The transcript can drop some or all Anthropic-added text between tags, keep the tags, and set no field to say so. That can produce this pair:

```
<system-note></system-note>
```

Seeing it doesn't tell you that text was removed.